**Cutting off an agent's MCP access in Managed Agents 0.20.0**

Suppose you update a session on self-hosted Claude Managed Agents 0.20.0 to take away an MCP server, receive a `400` error, and find that the agent can still reach the server. That outcome is what happens when the server and its toolset aren't removed together. To end the agent's access, send one session update that drops the MCP server along with the toolset that belongs to it. Release 0.20.0 treats these as the two required parts of removing an MCP server.